**Q: What can I filter the Claude per-user cost report by? I only care about fast-mode usage in the US.**

The legacy Claude Enterprise endpoint `GET /v1/organizations/analytics/user_cost_report` (key scope `read:analytics`) takes array filters of up to 100 items each, including:

- `user_ids[]`: tagged user IDs.
- `models[]` and `products[]`: both default to all.
- `speeds[]`: `fast` or `standard` inference mode.
- `context_windows[]`: the pricing tiers `0-200k` and `200k-1M`.
- `inference_geos[]`: `global`, `us`, or `not_available`, which matches rows whose region is unset.
- `slack_channel_ids[]`: usage originating from specific Slack channels.

Your case combines two of them:

```
GET /v1/organizations/analytics/user_cost_report?starting_at=2026-03-01T00:00:00Z&speeds[]=fast&inference_geos[]=us
```